Watching the bill for his overnight research agent, Kofi decides that condensing old conversation is simpler work than the research itself, and he would like a less expensive model to do it.

SDK-based context compaction allows that split. In the Anthropic Python SDK (0.74.1 or later), the `compaction_control` parameter of `client.beta.messages.tool_runner` has an optional `model` field that chooses the model used for summarization. Left out, it defaults to the main model. With `MODEL` and `SUMMARY_MODEL` holding the two model IDs he has chosen:

```python
runner = client.beta.messages.tool_runner(
    model=MODEL,
    max_tokens=4096,
    tools=tools,
    messages=messages,
    compaction_control={"enabled": True, "model": SUMMARY_MODEL},
)
```

Server-side compaction is the recommended option for Opus 4.6. Wanting a different, cheaper model for summaries is one of the two reasons to use the SDK approach, and running an older model is the other.